When the only engineer who understood a veterinary clinic chain's appointment-triage instructions went on leave, nobody could say who else maintained them, which release was live, or what outside service they called. Those instructions were an Agent Skill, a directory holding a `SKILL.md` file and any bundled files for Claude.

For organizations deploying Agent Skills on Claude Platform, the remedy is consistent naming conventions across the whole organization plus an internal registry with one entry per Skill. Each entry records five things:

- **Purpose:** the workflow the Skill supports.
- **Owner:** the team or individual responsible for maintenance.
- **Version:** the one currently deployed.
- **Dependencies:** required MCP servers, packages or external services.
- **Evaluation status:** the date and results of the last evaluation.

With such an entry, the clinic's remaining developers could have found the owner and the live version in one lookup.